Nadia trains new hires and often shows a Claude Desktop window on the projector while she talks. During one session, a notification told her the app was about to restart, although she was clearly using it.

Her IT team sets `autoUpdaterIdleRestartHours` (integer 1–72, since version 18.57950.0), the managed-configuration key that limits how many hours after download a Claude window in front can hold back an update on an idle device. For this key, idle means 10 minutes without input, even if someone is reading or presenting.

The notification comes a minute before the restart. Input, device tasks and unsaved work postpone it, so Nadia can give the computer some input when the notification appears. If this happens too often, her administrator can unset the key, and the hold then lasts until the update force-installs.